**`RunToCompletion` on the Go tool runner**

`RunToCompletion` is a method of the beta tool runner in the Anthropic Go SDK. Called with a context, it runs the tool use loop until Claude produces a final response. Its return values are a `*BetaMessage` and an error, and the message's `Content` field has the type `[]BetaContentBlockUnion`. Here `runner` comes from `client.Beta.Messages.NewToolRunner`:

```go
message, err := runner.RunToCompletion(context.Background())
if err != nil {
    log.Fatal(err)
}
```